Rania maintains a logistics dashboard and tends to treat her AI coding session like a bottomless drawer. She asks it to open one more file, then another, and assumes everything will stay available in full for the whole afternoon.

In Claude Code, that assumption does not hold. Context is Claude's working memory, and the context window is the amount of space that this memory can hold. The space is finite, so how she uses it matters.

Rania can manage it with three Claude Code commands. `/context` shows the context size and which categories take up the most room. `/compact` summarizes the conversation so far to free space, though compaction can lose details. `/clear` removes everything and starts from scratch. Writing specific prompts also leaves more of the limited window for the dashboard work itself.